A `3xx` redirect from an OTLP endpoint makes the Claude API disable the OpenTelemetry destination that points to it. The API doesn't follow redirects when it delivers spans, so the destination should use the URL that the endpoint redirects to. One other condition also leads the API to disable a destination on its own: all deliveries failing for 24 hours. A disabled destination doesn't receive spans, and the Console's **Delivery** column shows **Disabled** for it.